False alarms and missed bugs in model-driven vulnerability scanning can share one root: a mistaken picture of which inputs and services are trusted. Over-reporting happens when trusted client values or config are assumed to be attacker-controlled. Under-reporting happens when a service exposed to the internet is assumed to be internal only. In both cases the code was read correctly and the threat model was not. Anthropic named this poor grasp of trust boundaries as the most common source of false positives in its May 2026 Claude Opus guide, "Using LLMs to secure source code".